A developer who wants the newest release of Claude's sandboxed code runner, the code execution tool in the Claude API, has three current versions to choose from. In order they are `code_execution_20250825`, `code_execution_20260120` and `code_execution_20260521`, and the last of these is the latest. A tool definition that selects it looks like this:

```json
{"type": "code_execution_20260521", "name": "code_execution"}
```